A site reliability engineer at a streaming company is moving her monitoring stack. She wants a Rust migration script to register the new place where monitoring data goes, adjust it later and drop the old one.

Telemetry destinations in the Anthropic Rust SDK have methods for each step, on the beta resource `client.beta().organization().telemetry_destinations()`:

- `create(TelemetryDestinationCreateParams)`: `POST /v1/organizations/telemetry_destinations`
- `retrieve(TelemetryDestinationRetrieveParams)`: `GET /v1/organizations/telemetry_destinations/{destination_id}`
- `update(TelemetryDestinationUpdateParams)`: `POST /v1/organizations/telemetry_destinations/{destination_id}`
- `list(TelemetryDestinationListParams)`: `GET /v1/organizations/telemetry_destinations`
- `delete(TelemetryDestinationDeleteParams)`: `DELETE /v1/organizations/telemetry_destinations/{destination_id}`

Awaiting `create`, `retrieve` or `update` returns a `BetaTelemetryDestination`. The `list` call returns `Page<BetaTelemetryDestination>`, which helps her find the old entry, and `delete` returns `BetaDeletedTelemetryDestination`.

```rust
// params: TelemetryDestinationCreateParams
client.beta().organization().telemetry_destinations().create(params).await
```